`directory_connector` is the field of a List Connectors result (`GET /v1/organizations/connectors`, Claude API) that describes the directory listing a connector was added from. It is null for a custom connector. The example response shows this shape:

```json
"directory_connector": {
  "id": "id",
  "description": "description",
  "directory_url": "directory_url",
  "name": "name",
  "type": "directory_connector",
  "url": "url"
}
```

A Connector is a remote MCP server added for an organization's members. The Connectors API is in beta for Claude Enterprise organizations only, not Claude Platform (Claude Console) organizations or those with HIPAA readiness enabled.